Omar's team describes its local tooling in Docker Compose files, and he would like to retire a long `docker run` line that people keep mistyping. It starts their MCP testing UI with saved state and an encryption key.

The MCP Inspector fits into Compose as one service, with a named volume for its data and a Compose secret for the key file:

```yaml
services:
  inspector:
    image: ghcr.io/modelcontextprotocol/inspector
    ports: ["127.0.0.1:6274:6274"]
    volumes: ["mcp-inspector-data:/home/node/.mcp-inspector"]
    environment:
      MCP_INSPECTOR_SECRET_KEY_FILE: /run/secrets/mcp_inspector_secret_key
    secrets: [mcp_inspector_secret_key]
secrets:
  mcp_inspector_secret_key:
    file: ${HOME}/.config/mcp-inspector/secret-key
volumes:
  mcp-inspector-data:
```

The top-level `secrets` entry names the key file on the host, and the top-level `volumes` entry declares `mcp-inspector-data`. Without Swarm, the secret is a bind mount that keeps the host file's owner and mode, so the `0600` key file must be owned by uid `1000`.